**Q: What goes in the help text for a slash command with subcommands?**

The built-in help template in the plugin-dev plugin's command-development skill (file `documentation-patterns.md`, in Anthropic's claude-plugins-official repository) uses three sections for a Claude Code slash command. USAGE gives the syntax. SUBCOMMANDS lists each subcommand with its argument, where it takes one, and a one-line description. EXAMPLES shows sample invocations such as `/command deploy staging`. A closing pointer sends users to `/command [subcommand] --help` for detailed help on a single subcommand. The YAML frontmatter at the top of the file declares `argument-hint: [subcommand] [args]`.

```markdown
  SUBCOMMANDS:
    init [name]       Initialize new configuration
    deploy [env]      Deploy to environment
    status            Show current status
    rollback          Rollback last deployment
    help              Show this help
```